**The life of one inquiry, in order**

This timeline follows a request for quotation (RFQ) through customer-inquiry-intake, a skill in the Claude for Manufacturing plugin.

**The request.** Someone at the plant says "an RFQ came in," "can we quote this," "should we bid this job," "read this inquiry," or "what's missing from this RFQ?" Phrases like these are what the skill is meant for.

**After extraction.** Claude fills two separate registers. One lists what the RFQ never stated, and the other lists what it stated two different ways.

**Before any contact with the customer.** The request is checked for manufacturability against what the plant can build. A hard disqualifier stops the sequence here. If there is none, Claude drafts the questions back as an email ready to send, not as a checklist.

**Without waiting for a reply.** Claude recommends bid or no-bid provisionally and names the unanswered question that would change its recommendation. A no-bid is never asserted as a decision. The skill's output ends at this point, with the registers, the questions and the recommendation. Machine hours, cycle times and costing belong to the quote-build skill.

**When answers arrive.** They may turn up pasted into a new chat with nothing attached, which is enough to continue. Claude looks under `## Open inquiries` on the Open work page for the RFQ reference, or the customer and part, before it builds any form. On finding the entry, it resumes at the form's `paused_at_step` and says so in the reply's first line. The answers re-enter at extraction rather than at scoring, after which Claude re-scores and reports what moved.

**When nothing arrives.** The inquiry is surfaced as stale. That status never cancels, declines or closes it.